# Pairing session: ruling out our own mistakes before escalating a ZDR status

Priya and Tomasz work for a vendor whose end customers apply to Anthropic for zero data retention (ZDR) on Claude's Covered Models. One end customer has confirmed its approval and linked its user profile to the approved organization, yet the vendor's dashboard shows no status.

**Priya:** How does the dashboard read approvals?

**Tomasz:** One list call for all user profiles.

**Priya:** The list call omits the status. Each profile has to be retrieved by ID. Try it with the Python SDK.

```python
client = anthropic.Anthropic()

profile = client.user_profiles.retrieve(profile_id)

print(profile.programs)
```

**Tomasz:** Should I add a beta for user profiles?

**Priya:** No. Leave off anything named `user-profiles-` plus a suffix. Some of those betas drop the status, and we'd misread an approved customer.

**Tomasz:** Suppose `programs.efs.features.data_retention_exemption.status` still isn't `active`.

**Priya:** Then the requests stay in the workspace with 30-day retention, and we audit ourselves. Does the organization serving end customers have a Legacy ZDR arrangement? Has Anthropic approved our company for Enterprise Frontier Safeguards? We need the approval, though we don't have to set it up.

**Tomasz:** Yes to both. The organization creating profiles is on the Claude API, set to **Customer use**, without HIPAA readiness, and we have an admin who can accept terms.

**Priya:** Which terms did that admin accept? We need the Platform Zero Data Retention terms. The Enterprise Frontier Safeguards terms don't replace them. Then confirm that the profile's `access_type` is `application`.

**Tomasz:** I'll verify both before we ask the account team.